# Code review: tracing a custom tool in a Managed Agents worker (Python)

This review covers a worker that uses the Claude Python SDK to read a Claude Managed Agents session's events and run a custom tool locally. SDK tracing is in beta, so span names and attributes can change. In the code, `tracer` is the worker's OpenTelemetry tracer, `call` is an `agent.custom_tool_use` event and `session` is the session object.

```python
with tracer.start_as_current_span(f"run_tool {call.name}"):
    output = get_latest_version(**call.input)
```

**Comment 1: add attributes.** The SDK didn't run this tool, so the span's name and attributes are your choice. Copying the SDK's convention lines the span up with tool-runner spans in dashboards:

```python
with tracer.start_as_current_span(
    f"run_tool {call.name}",
    attributes={
        "gen_ai.operation.name": "execute_tool",
        "gen_ai.tool.name": call.name,
        "gen_ai.tool.call.id": call.id,
        "anthropic.session.id": session.id,
    },
):
    output = get_latest_version(**call.input)
```

The alternative is `client.beta.sessions.events.tool_runner()`, a helper that executes tools for you and emits `anthropic.custom_tool_use <name>` spans carrying the same attributes.

**Comment 2: fix the alert.** The proposed rule pages on any span whose status isn't OK. Every `anthropic.sessions.events.stream` span would trigger it, because an event stream never ends naturally and closing it is recorded as a cancel, with status UNSET. Alert on ERROR instead.

**Comment 3: exporter settings don't belong to the Claude client.** The SDK has none of its own and writes into whichever OpenTelemetry provider is registered. Set `OTEL_EXPORTER_OTLP_ENDPOINT` before the process starts, using the base URL, because the exporter appends `/v1/traces`.

**Comment 4: production readiness.** Replace `SimpleSpanProcessor` with `BatchSpanProcessor(OTLPSpanExporter())`, and call `provider.shutdown()` on exit so the final batch is flushed. The vendor token in the worker's configuration can go away if the worker exports to an OpenTelemetry Collector, a vendor-neutral proxy that batches, retries, redacts and forwards spans to one or more backends.